The binder-gauntlet skill in Anthropic's anthropics/life-sciences repository holds that a structure predictor's interface confidence is the field's standard first filter for designed binders, "and it is only that". The skill supplies the remaining computational diligence a protein-engineering or pharma team expects, in three parts. Part A gives evidence, with controls, that the binding claim survives checks the design loop did not optimise against. Part B profiles each design's developability. Part C is an honest dossier stating what was not checked. Although target-agnostic and tool-agnostic, the skill names common open tools and literature thresholds.